A plant maintenance coordinator has never written a formal proposal for a process change and wants to know what the finished document will contain. With the `/change-request` skill in Anthropic's Operations plugin, the output is a markdown document that opens with this header:

```markdown
## Change Request: [Title]
**Requester:** [Name] | **Date:** [Date] | **Priority:** [Critical/High/Medium/Low]
**Status:** Draft | Pending Approval | Approved | In Progress | Complete
```

Eight sections follow, in order: Description, Business Justification, Impact Analysis, Risk Assessment, Implementation Plan, Communication Plan, Rollback Plan and Approvals Required.

The header tells a reader who asked, when, how urgent the change is and where it stands. Priority takes one of four values and status one of five. The Description section then states what is changing and why.